**Q: I'm new to Zoom's Windows SDK. Do I have to draw the video frames myself, or can the SDK put them on screen for me?**

Either approach is available. The `video-sdk/windows` skill in the partner-built Zoom plugin for Claude describes two rendering paths in the Zoom Video SDK for Windows. With the Canvas API, the SDK renders the video to your application's HWND, its window handle; the skill marks this path as recommended. With the Raw Data Pipe, your application receives the YUV video frames itself; the skill labels this path advanced. For help choosing between them, the skill points to its `concepts/canvas-vs-raw-data.md` document.